**My agent lives in Claude Managed Agents. Do I work through the Claude Opus 5.6 migration checklist like everyone else?**

No, that path is for a different kind of code. The Claude Opus 5.6 migration steps, with their checklist for each starting model, apply to code that calls the Messages API. Claude Managed Agents has its own steps for moving an agent to a new model, and those are the ones to follow for your agent. If your product also has parts that call the Messages API directly, handle those with the Messages API migration steps, and keep in mind that changing only their model ID to `claude-opus-5-6` can produce 400 errors.